**Is the `cma-egress` proxy transparent? I'm assuming any process in a self-hosted Claude Managed Agents sandbox gets routed through it automatically.**

No, the program has to cooperate. `cma-egress` is the egress gateway, the proxy that stands between your sandboxes and the internet. Once it's on, it is the only way out of a sandbox, and sandboxes locate it through `HTTPS_PROXY` and the related proxy variables. A program that honors those variables can reach the hosts in the server's `egress.allowed_hostnames` list. A program that ignores them has no internet access at all. Java tools such as Maven and Gradle fall into the second group: they don't read the variables, so they reach nothing, even when the host they want is on your list.